Turning a PHP list of conversations into a Claude API message batch requires giving each one a name of your choosing and a description of the call to make. The Claude PHP SDK expects the name under `customID` and the call, such as model `claude-opus-5-6` with a limit of 1024 tokens and the messages, in an array under `params`.

```php
$requests = [];
foreach ($conversations as $i => $messages) {
    $requests[] = [
        'customID' => "req-$i",
        'params' => ['model' => 'claude-opus-5-6', 'maxTokens' => 1024, 'messages' => $messages],
    ];
}
$batch = $client->messages->batches->create(requests: $requests);
```